Plugin-dev's skill-development skill names four common mistakes to avoid when writing a skill for a Claude Code plugin. The first is a weak trigger description. The second is putting too much in SKILL.md. The third is writing in second person. The fourth is missing resource references, where SKILL.md never mentions bundled files such as those in `references/` or `examples/`.